**Allowing npm, Yarn, PyPI, and crates.io under the unified HIPAA configuration**

Claude Code cloud sessions in personal environments can be given the npm, Yarn, PyPI, and crates.io registries when the unified HIPAA configuration is applied, along with a few other hosts like `raw.githubusercontent.com` and Ubuntu's package archives. This set is smaller than the default allowlist. An Owner grants it by choosing **Package managers only** in the **Domain allowlist** row under **Allow network egress**. An Owner who wants only the hosts in **Additional allowed domains** chooses **None** in that row.